A sales team's agent connects to a CRM vendor's tool server, and the vendor releases new actions every month. The developer keeps a list of tool names with an approval rule for each and rechecks the list after every release, afraid that a new action will slip through.

Claude Managed Agents (beta) removes the need for that list. An `mcp_toolset` entry represents the tools of an MCP server, and a permission policy controls which calls can run. A policy set in `default_config.permission_policy` on that entry covers the server's tools, including tools that it adds later. In Python, for a server named `crm` in `mcp_servers`:

```python
{
    "type": "mcp_toolset",
    "mcp_server_name": "crm",
    "default_config": {
        "permission_policy": {"type": "always_ask"},
    },
}
```

New tools then wait for approval too. The coverage holds for `always_allow` as well: later additions would run without a check.